**Q: Our ad submissions have copy, targeting info and an image. Following the Claude Cookbook content moderation guide, do I process those separately?**

One call handles all three. The Python helper `extract_fields` in "Content policy enforcement with Claude" takes the submission, the extraction schema, the active ruleset's model-judged (derived) fields and the image path:

```python
submission = {
    "headline": "Get up to $1,500 in bonus bets",
    "body": "New BetPeak members get up to $1,500 in bonus bets on signup. 21+.",
    "brand": "BetPeak",
    "targeting": {"min_age": 21, "geo": "US-NJ"},
}
fields = extract_fields(submission, schema, active.get("derived_fields", {}), image_path=img_path)
```

For this synthetic sportsbook ad, the guide's run returned typed values including `ad_category: "gambling"`, `age_gate_shown: 21`, `disclaimer_text: "Gamble Responsibly."` and `target_min_age: 21`. The creative image carried the 21+ badge and the small-print disclaimer strip.